The Hubstaff MCP server, as listed in the Claude marketplace, provides five tools:

```
call_endpoint
describe_endpoint
list_endpoints
list_organizations
record_feedback
```

Three of the names refer to endpoints: `call_endpoint`, `describe_endpoint` and `list_endpoints`. The remaining two are `list_organizations` and `record_feedback`. Hubstaff's listing describes the server as a way for AI tools to understand and work with workforce data in real time.